# Troubleshooting: Claude Tag and Linear after setup

This entry applies when an admin has added the Linear connector to Claude Tag and someone is unsure whether it works.

**You can't tell whether the connector is live.** Go to a channel where the connector is on, start a new thread, and send:

```text
@Claude what can you access from this channel?
```

Claude replies with a list. Linear shows up in it once the connector is live. Both conditions of the check matter: the channel must be one where the connector is on, and the thread should be new.

**Claude uses Linear in new threads but hasn't in an older one.** New threads pick up the connector by themselves. A thread that already existed works differently: there, ask Claude to use the service by name. For example:

```text
@Claude use Linear to file a ticket for the bug described above
```

**You aren't sure the Linear plugin was added.** The connector is meant to be paired with the Linear plugin from Anthropic's plugin marketplace, because the plugin is how Claude knows how to call Linear's API. There are two routes for adding it. If the connect form offers a box to include the Linear plugin, that box should stay selected. If the form makes no such offer, an admin adds the plugin from the **Skills and plugins** tab of the Claude Tag settings, at https://claude.ai/admin-settings/claude-tag?access=plugins.